The `ant` CLI always gets its access token from Application Default Credentials (ADC) when it uses Claude Models on Google Cloud (Anthropic managed). It accepts no token provider, no credentials object, and no setting to skip authentication. The CLI also doesn't send requests for this offering to the address in `--base-url` or `ANTHROPIC_BASE_URL`.